**Comparison: how each Claude Tag credential type responds to an update**

In the Claude Tag API (beta, Claude Enterprise organizations only), `POST /v1/organizations/claude_tag/bundles/{bundle_id}/credentials/{credential_id}` updates a credential in a Bundle. Some behavior is common to all four types that the API manages, and some depends on the type.

**Common to every type**

- A top-level field that you omit stays as it was.
- `display_name` overwrites the name.
- `allowed_hosts` and `path_prefixes` overwrite the entire list. They never append, so resend the entries that you want to keep.
- An `auth` object must carry the credential's current `type`. Moving to a different type means deleting the credential and adding a new one.

**Different by type**

| Type | Effect of sending `auth` | Secret inside `auth` |
| --- | --- | --- |
| `bearer` | Whole object replaced | `headers`, listing every header with its value |
| `basic` | Whole object replaced | `username` and `password` |
| `gcp_service_account_key` | Only the included fields change; `null` resets an optional one | `key` |
| `oauth2_jwt_bearer` | Only the included fields change; `null` resets an optional one | `private_key` |

Whatever secret you send takes the place of the stored one, which is how rotation works.

**When the secret is mandatory**

Two kinds of update fail with `400` and the code `credential_auth_required` unless they include the secret from the last column. The first widens or shifts what the credential matches, so that requests it used to skip now qualify; adding a host and replacing a host are both examples. The second alters a setting inside `auth`, such as `scope` or `token_endpoint`.